Months after his parser improvement might be merged into the Anthropic SDK for Rust, could a hobbyist programmer take it back, or charge for it? He checks before signing. Section 2 of the project's Individual Contributor License Agreement v2.2, Grant of Copyright License, rules out both for the licensed uses. Subject to the agreement's terms and conditions, he grants Anthropic, PBC and recipients of software it distributes a copyright license that is perpetual, worldwide, non-exclusive, no-charge, royalty-free, and irrevocable. The license allows them to reproduce, prepare derivative works of, publicly display, publicly perform, sublicense, and distribute his Contributions and such derivative works. Because it is non-exclusive, Anthropic, PBC and its recipients are not made the only permitted users of his code.